An operations analyst at a hotel group needs a weekly usage report from the company's video meetings. The job has to run on schedule, retry in a strictly defined way after a failure, and avoid doing the same work twice. The decision matrix in "APIs vs MCP Routing," a guide in the partner-built Zoom plugin from Anthropic's knowledge-work-plugins repository, sends this kind of requirement to the `zoom-rest-api` skill, which covers Zoom's REST API.

That row of the matrix lists deterministic automation, configuration, reporting, scheduled jobs, and strict retries/error handling. The reason it gives is "Direct control over requests, retries, and idempotency," where idempotency means that repeating a request has the same effect as sending it once. The analyst's task involves reporting, scheduling and strict retries, so it is routed to `zoom-rest-api` rather than to `zoom-mcp`, the skill for AI-driven tool workflows.